**Q: If I add our MCP server in the Claude Tag admin settings, does it go live for everyone? I only want one team's channel to have it.**

It does if you add it from the **Claude's connectors** tab under **Organization settings > Claude Tag**. A server added there is turned on in every workspace and channel, unless its host is already listed on that tab. To keep the reach narrower, take one of two other routes: connect the MCP server for one workspace or channel, or add it to a new bundle so that it reaches only the places where that bundle applies. For a single team channel, start from that channel's page and click **Add** under **Claude's access**.